**Rate limiting in MCP Sampling**

Rate limiting appears among the security considerations for Sampling in the Model Context Protocol (MCP), the feature through which servers request LLM completions from clients. Clients that support Sampling SHOULD implement it. The recommendation is addressed to clients specifically, alongside user approval controls and respect for model preference hints. As of protocol version `2026-07-28`, Sampling is deprecated: new implementations SHOULD NOT adopt it, and existing ones SHOULD migrate to integrating directly with LLM provider APIs.